**Finding and configuring the MCP Inspector TUI's `auth.log`**

With no configuration, the MCP Inspector's TUI client (`mcp-inspector --tui`) writes `auth.log` into `~/.mcp-inspector` at the `info` level. To send the file to a different directory, set `MCP_INSPECTOR_LOG_DIR`. To change the level, give `LOG_LEVEL` a pino level name. Both environment variables are specific to the TUI, and no other Inspector client reads them.